**Creating comments and replies in the Google Drive API v3**

`POST /files/{fileId}/comments` creates a comment from a body of `{"content": "..."}`, and the optional `anchor` or `quotedFileContent` fields make it an anchored comment. `POST /files/{fileId}/comments/{commentId}/replies` takes one of three bodies:

```json
{"content": "..."}
{"action": "resolve"}
{"action": "reopen"}
```

The first adds a text reply, the second resolves the comment, and the third reopens it. Comment endpoints require an explicit `fields=` param. The google-drive-api skill in Anthropic's claude-tag-plugins repository documents both calls.